A probe that reaches the root of the Claude Tag gateway sample without a token is answered with 401, so that address cannot serve as an unauthenticated health check. Whatever body a caller sends is ignored, and no part of the request is forwarded. The answer discloses no more than `GET /list-services`, the sample's discovery route, already makes available to the same caller. This is the behavior of the sample's readiness route, reachable as `GET /` or `POST /`.